**Q: What happens to gross margin in the report-builder skill's product profitability example if my export has no cost column?**

The report shows revenue and units only, and says that margin is unavailable. That sample report spec (saved report definition), from Anthropic's Small Business plugin, is built from an uploaded monthly sales export. It calculates gross margin as revenue minus COGS (cost of goods sold), divided by revenue, so it requires a COGS column in the export:

```
Gross margin  =  (revenue - COGS) / revenue       [uploaded sales CSV]
```

The condition is written into the spec itself:

```
Notes:        COGS column must be present in the export. If absent, report
              revenue and units only and say margin is unavailable.
```